How long a custom tool runs decides how an application should answer its calls on the Claude Messages API. If the output is back within seconds, returning it as an ordinary tool result is the simpler choice and avoids the extra request and response that a delayed result usually adds. If the work takes minutes, as with builds, test runs, or jobs on another system, async tools fit: the application answers immediately and supplies the outcome afterward.